Keeping triage decisions consistent from one request to the next is the reason for a gap-filling step in the ai-governance-legal plugin. Sometimes the outcome for a proposed AI use case hinges on a criterion that the team's playbook never defined. In that case Claude is instructed to name the uncovered question, ask the user for a default position, and say that it will record the answer in the practice profile, the plugin's CLAUDE.md file. This instruction belongs to the use-case-triage skill in the anthropics/claude-for-legal repository.